`configs` is the part of a `computer_toolset_20260801` or `browser_toolset_20260801` entry that adjusts individual member tools, and it decides where two Claude API properties go. `defer_loading` is set inside `configs`, on each member, with the same value for every enabled member. `cache_control` stays outside `configs`, on the toolset entry itself:

```json
{
  "type": "browser_toolset_20260801",
  "configs": {
    "javascript_exec": { "enabled": true }
  },
  "cache_control": { "type": "ephemeral" }
}
```

Don't put `cache_control` on an entry whose members defer. Set the breakpoint on a non-deferred tool instead.